**With `budget_tokens` at 2,048, will Claude Opus 4.5 cut its reasoning off at token 2,048? I want a guaranteed upper bound.**

No cutoff happens there. In extended thinking, the Claude API's deprecated fixed-budget mode, using up `budget_tokens` isn't enforced. Claude Opus 4.5 may finish thinking short of 2,048 tokens, or it may go over.

The guaranteed bound comes from `max_tokens`, which is the hard limit, so set that field to the most you are willing to allow. The budget value is still validated when the request arrives: it must be at least 1,024 tokens, and without interleaving (thinking between tool calls) it must be less than `max_tokens`. Breaking either rule returns a 400 error.